**I'm new to the claude-for-manufacturing plugin. Is there a filled-in geometry estimate I can study to learn the layout?**

Yes. The geometry estimate contract in Anthropic's claude-for-manufacturing plugin includes a worked YAML example with sample data. It describes a path C2 part, meaning one whose model is generated from a drawing, built in Fusion. Header fields come first:

```yaml
contract_version: 1
site: Fairview
inquiry_ref: "EH-RFQ-0912"
line_no: 1
part_number: PN-4471-B
part_number_verbatim: "4471-B"
geometry_path: C2
drawing_revision_priced_to: "2"
```

After the header come the sections `model`, `stock`, `datums`, `features`, `setups`, `operations`, `tolerances`, `unreadables`, `questions_for_estimator`, `cost_down_proposals` and `approval`, in that order. The closing `approval` block has `status: draft`, with `by`, `at` and `note` all null.